**Side by side: a copy of the coordinator and a dedicated worker**

A coordinator in a Claude Managed Agents (beta) multiagent session can delegate to two kinds of roster entry, both listed in `predefined_agents` under `subagents`. One is `{"type": "self"}`, which spawns a copy. The other is a reference to a separately created agent, such as `worker.id` in the Python SDK.

| | Copy from `{"type": "self"}` | Worker agent |
|---|---|---|
| Model | The coordinator's | Its own `model` |
| System prompt | The coordinator's | Its own `system` |
| Tools | The coordinator's | Its own `tools` |
| Setup | No second agent to create | A second `client.beta.agents.create` call |
| When to add it | First | After the `self`-only roster |

A copy matches the coordinator except in one respect: it is unable to delegate onward. A coordinator on `claude-opus-5-6` therefore produces copies that also run on `claude-opus-5-6`, whether their task is hard analysis or plain reading.

Plain reading is where the worker comes in. Searching, reading and extracting consume many input tokens while demanding little hard reasoning, so a smaller current-generation model suits them. Claude Haiku 5.5 fills the role, and Claude Sonnet 5.6 is the option when the worker needs more judgment. Listing the worker does not make it inherit anything from the coordinator's model, prompt or tools, since the entry only points at it, and its tokens are billed at its own model's rates.

The worker joins `self` in the roster instead of replacing it:

```python
"subagents": {"type": "enabled",
              "predefined_agents": [worker.id, {"type": "self"}]}
```

Both kinds of subagent share the session's container and filesystem, run in their own threads, and return only a report to the coordinator.